**Exercises: computing a subagent's effective web access**

In a Claude Managed Agents multiagent session (beta), a coordinator agent spawns subagents from its roster. The `web_search` and `web_fetch` tools can be restricted by an allow-list (`allowed_domains`) or a block-list (`blocked_domains`). A roster agent's call has to pass three layers: the agent's own lists, the lists of each agent that called it, and the lists the coordinator has at that moment. Allow-lists combine by intersection and block-lists by union.

**Exercise 1.** The coordinator allows `example.com` and `example.org`. A researcher on the roster allows `example.org` and `example.net`. Which domains can the researcher fetch?

*Answer.* Only `example.org`, the one domain on both lists. Listing `example.net` gains the researcher nothing, because a subagent's settings cannot extend access beyond what its callers have.

**Exercise 2.** The coordinator blocks `example.com`. The researcher blocks `example.net`. What is blocked for the researcher?

*Answer.* Both domains. A block set at any layer carries through, even when the researcher's own list never mentions it.

**Exercise 3.** The coordinator allows only `example.com`. The researcher allows only `example.org`. What does the researcher observe?

*Answer.* The intersection is empty. The web tools still appear among the researcher's tools, yet each call ends in `url_not_allowed`.

**Exercise 4.** Repair exercise 3 so that the researcher can reach `example.org`.

*Answer.* Add `example.org` to the coordinator's `allowed_domains`. Editing the researcher alone cannot open that domain. The rule to design by is containment: every roster agent's allow-list should be a subset of the coordinator's, so the coordinator's list needs each domain that any of its specialists must visit, and the specialists narrow from there.